**Moments when a coding agent should consult its advisor**

Look around first, then ask, then write: that is the order a Claude executor model is asked to follow when a stronger advisor model is available. Recurring errors, a possible change of approach and apparent completion are also occasions to ask. Work beyond a few steps calls for at least two consultations, one before the approach is fixed and another before finishing. Where fresh tool output dictates the next action in a short task, repeat calls are unnecessary because most value arrives before the approach crystallizes. These rules form Anthropic's suggested timing prompt for the advisor tool (beta header `advisor-tool-2026-03-01`).